**Q: We run Claude Tag in Slack and I'm tired of configuring channels one at a time. Is there a way to set rules based on what a channel is called?**

Yes, Claude Tag has **Channel name rules**, which steer where Claude works by a Slack channel's name instead of channel by channel. In the admin settings, go to **Claude's access > Channels**, open the **Slack** page or an individual workspace's page, switch to the **Advanced** tab, and look in the **Channels** group.

The rules come in two parts. **Blocked channel patterns** is a list of name patterns for channels Claude should stay out of. **Auto-join channels** is a table of patterns for public channels Claude should join when they're created or renamed.